**What a `gatewayInternalNetworks` block doesn't prove**

A block in `gatewayInternalNetworks`, the Claude Code managed setting (v2.1.268 or later) that lets `/login` accept a Claude apps gateway on public IPv4 space, narrows who can sign in. It doesn't prove where a machine is. Declare only address space your organization controls. A block shared with other tenants, such as a cloud provider's public range, lets anyone inside it pass the same check.